**One call per page instead of one call per Zoom user**

Retrieving N Zoom users individually through `GET /users/${id}` spends N API calls. A list endpoint returns users in pages, so the cost becomes a single call for each page:

```javascript
const allUsers = await zoom.request('GET', '/users?page_size=300');
```

The partner-built Zoom plugin in the anthropics/knowledge-work-plugins repository advises this bulk approach in the rate-limiting guide of its rest-api skill. There it appears among the best practices under the heading "Use List Endpoints with Pagination".